**Q: With a couple hundred test cases, is `/claude-api build-eval` going to flood my chat with scores?**

It is designed not to. The workflow prefers to report results as a one-line headline together with the path to `report.html`, the report file for you to open, instead of listing individual cases, prompts or per-case scores in the conversation. There is one exception: it may call out one or two specific cases in chat when there is a reason for you to look at those first. Its messages are meant to stay short and focused on outcomes, covering what was built, the number it produced, what needs your attention, and a path or link to open.